A single Claude Platform feature can qualify for zero data retention while failing to qualify for HIPAA, and the automatic summarizing of long conversations is such a case. When the Messages API replaces older turns with a summary after a token threshold is reached, the work is ZDR eligible, subject to restrictions on Covered Models, and HIPAA ineligible. The feature in question is threshold compaction, currently in beta and turned on with a `compact_20260112` edit.